Race results from last weekend's marathon sit in a large CSV on an organizer's laptop. The developer of the timing app wants an agent to compute age-group rankings from it and has been pasting rows into messages.

Claude Managed Agents can start a session with the file already in its sandbox. Upload the CSV through the Files API, then attach it to the session as a resource of this shape:

```
{type: "file", file_id, mount_path}
```

Here `file_id` refers to the uploaded file and `mount_path` says where it appears on disk. A file seeded this way is read-only. The agent can read and analyze the results, but it cannot correct a misspelled runner's name in that mounted copy, so the rankings and any fixes have to be written somewhere else.